**Our signup form collects almost nothing, so I can't prove who my customers are. Am I blocked from using Claude user profiles?**

I was bracing for some identity check before a profile goes live.

**Answer:** You aren't blocked. A Claude Platform user profile, the record that lets Anthropic tell one end customer's requests from the rest, needs no identifying information to create or to use. How much you tell Anthropic about the customer is your platform's decision. A name is optional, metadata is optional, and so is every other field in the `POST /v1/user_profiles` body, which can be as small as `{}`.

Anthropic also doesn't verify the details you choose to send. Create one profile per customer with as much or as little as you like, then send its ID on that customer's requests.